Kwame's team uses Claude Platform on AWS. A colleague sent him a command for retiring a workspace, but it points at `api.anthropic.com` with a bearer key, and Kwame works with AWS credentials.

The beta Archive Workspace endpoint has its own form on Claude Platform on AWS. The POST goes to a regional `aws-external-anthropic` host and is signed with SigV4, which curl does through `--aws-sigv4`:

```bash
curl https://aws-external-anthropic.$AWS_REGION.api.aws/v1/organizations/workspaces/$WORKSPACE_ID/archive \
    -X POST \
    -H 'anthropic-version: 2026-10-21' \
    --aws-sigv4 "aws:amz:$AWS_REGION:aws-external-anthropic" \
    --user "$AWS_ACCESS_KEY_ID:$AWS_SECRET_ACCESS_KEY" \
    -H "x-amz-security-token: $AWS_SESSION_TOKEN" \
    -H "anthropic-workspace-id: $ANTHROPIC_AWS_WORKSPACE_ID"
```

The access key pair goes in `--user` and the session token in `x-amz-security-token`. Two separate workspace variables appear: `$WORKSPACE_ID` in the path names the workspace to archive, and `$ANTHROPIC_AWS_WORKSPACE_ID` fills the `anthropic-workspace-id` header.